A paralegal at a small property firm opens each lease PDF, copies the pages into a text editor, tidies them by hand, and pastes the result into a prompt. She wants one call that turns a file path into text ready for Claude.

The Claude Cookbook guide "Summarization with Claude" (published August 7, 2024) does this in Python with `get_llm_text(path)`. It chains three steps: extraction with the `pypdf` library, cleanup, and truncation. The returned text then goes into the summarization prompt. Truncation is approximate, since it assumes 4 characters per token.

```python
import re
import pypdf

def extract_text_from_pdf(pdf_path):
    with open(pdf_path, "rb") as file:
        reader = pypdf.PdfReader(file)
        text = ""
        for page in reader.pages:
            text += page.extract_text() + "\n"
    return text

def clean_text(text):
    text = re.sub(r"\s+", " ", text)
    text = re.sub(r"\n\s*\d+\s*\n", "\n", text)
    return text.strip()

def prepare_for_llm(text, max_tokens=180000):
    return text[: max_tokens * 4]

def get_llm_text(path):
    extracted_text = extract_text_from_pdf(path)
    cleaned_text = clean_text(extracted_text)
    return prepare_for_llm(cleaned_text)
```